Changing branch protection, editing webhooks, or altering settings on github.com is possible for a Claude Code session whose saved GitHub token permits it, since these requests go out with the credential attached. The self-hosted Agent Proxy, in public beta, doesn't count them among the requests it refuses. Two controls remain with the administrator: a token scoped to the minimum permissions required, and a request hook that enforces any other policy.